**Q: Retrying an MCP `tools/call` after `input_required`: reuse the JSON-RPC id so the server can match them up?**

No, the `id` MUST be different. In the ephemeral tool workflow of the Model Context Protocol proposal SEP-2322 (Multi Round-Trip Requests, created 2026-02-03), which covers tools that keep no server-side state, the original call and the retry are completely independent requests. The `input_required` response has already terminated the first one. The server that handles the retry needs nothing beyond what that request contains, which includes the `inputResponses` and the `requestState` it was given, so there is no earlier request to match. If the first call used `"id": 2`, the retry might use `"id": 3`. SEP-2322 is Final, and the current MCP specification covers any later changes.